A contractor inherits a Windows desktop app that is supposed to host Zoom meetings inside its own window, and joining keeps failing. Before she spends a day attaching a debugger, she wants a short list of basics to rule out.

The Zoom plugin, a partner-built Claude plugin in Anthropic's knowledge-work-plugins GitHub repository, includes such a list. It is titled "Meeting SDK Windows 5-Minute Preflight Runbook" and lives at `partner-built/zoom-plugin/skills/meeting-sdk/windows/RUNBOOK.md`. Its instruction is brief: "Use this before deep debugging." The runbook walks through the integration surface, required credentials, lifecycle order, event and state handling, cleanup and upgrade posture, quick probes, and a fast decision tree, then points to official Zoom documentation. The contractor works through those checks in order on her Zoom Meeting SDK integration first.